**Do you need to set a beta header yourself for memory stores in Python?**

No manual header is needed when you call Claude Managed Agents memory stores through the Anthropic Python SDK. Calls such as `client.beta.memory_stores.create(...)` and `client.beta.sessions.create(...)` sit under `client.beta`, and the SDK attaches the required `anthropic-beta` header to each method in that namespace. A header is required because, as of April 24, 2026 (the date of the Claude Cookbook guide "Build agents that remember your users"), memory stores were a public beta feature. Expect that the API could change before it reaches general availability.